Tool set changes invalidate the structured outputs grammar cache when a request uses both structured outputs and tool use. This holds on Claude Mythos Preview and every model with a version number of 5.5 or lower. The cache stores grammars that the Claude API compiles from schemas, and for such a combined request the set of tools affects it alongside the JSON schema structure. Sending a different set of tools therefore invalidates the cache even when the output schema is unchanged.